Need desktop control by screenshot, mouse and keyboard on an Opus model? Seven qualify: `claude-opus-4-5-20251101`, `claude-opus-4-6`, `claude-opus-4-7`, `claude-opus-4-8`, `claude-opus-5`, `claude-opus-5-5` and `claude-opus-5-6`. Three Mythos models (`claude-mythos-5`, `claude-mythos-5-1`, `claude-mythos-5-2`) and three Fable models (`claude-fable-5`, `claude-fable-5-1`, `claude-fable-5-2`) qualify too. All of them support Claude Platform's computer use tool, although the accepted tool version differs between models.